Tomás, a paralegal, has just opened a new screen in Claude that gathers everything that can be added to it. He cares about only one category today, the connectors, and would like to narrow the view instead of scanning the whole collection.

The screen is Claude's Plugins page, the single place to find, add, and manage skills, connectors, and plugins. It has four tabs: all, connectors, skills, and other. Tomás can pick the connectors tab for his purpose, or go back to the all tab. The page also has search, for when he is looking for something specific, and an Add option. A claude.com changelog entry announced the Plugins page as rolling out to Team plans, with Enterprise plans to follow.